**Web search and connected tools in Claude's voice mode**

Voice mode in the Claude apps is a spoken conversation in which Claude can still use web search and the tools that the user has connected. Examples of connected tools include Gmail, Google Calendar, Google Docs, and Slack. These tools work the same way as in text chat and follow the rules of the user's plan: Free allows one connected tool, and paid plans allow more. Some results can't be shown on screen, and using several tools at once can add a short delay.